**Our tag key is `team`, and I sent `Team` when updating a Claude project. Shouldn't the API figure that out?**

It won't. In an Update Project Tags request to the Claude Admin API (`POST /v1/organizations/apps/projects/{claude_project_id}/tags`), each name in `tags` has to match the `key` of one of your organization's tag keys exactly, and letter case counts. `Team` and `team` are different names.

A name with no exact match produces HTTP 400, with `unknown_tag_key` in `error.details.error_code` of the response body. Copy the key's spelling and capitalization precisely and send the request again. This API is in beta for eligible Claude Enterprise organizations.